In a university web design seminar, a student asks why a model that has seen countless websites keeps producing the same plain one. The instructor points to Anthropic's explanation in "Improving frontend design through Skills," published November 12, 2025. Anthropic names the cause distributional convergence. While sampling, a model predicts each token from statistical patterns in its training data. On the web, safe design choices dominate that data: the ones that work universally and offend no one. So when nobody gives direction, Claude samples from this high-probability center, and the result is the familiar look of Inter fonts and purple gradients on white. The practical consequence, in Anthropic's account, is that the person prompting has to say which defaults to avoid and which alternatives to prefer.